Picture two agents in Claude Managed Agents that are alike in every way except their model. The first lets Claude determine, task by task, whether to think and how much, which is adaptive thinking. The second thinks against a fixed token budget, which is extended thinking. The difference points to the model generation: the second agent is on a Claude 4.5 model, the single exception to the adaptive setup that Managed Agents uses everywhere else. Its budget isn't open to adjustment.